A cloud administrator learns that the long-horizon coding agent demo (`anthropics/riv2025-long-horizon-coding-agent-demo`, now archived) is being denied whenever it calls its model, and he is asked which permissions to grant.

The default model, `us.anthropic.claude-opus-4-6-v1`, is a cross-region inference profile with the prefix `us.anthropic.*`, which the CDK-generated `anthropic.*` wildcard does not match. The repository's `LEARNINGS.md` fixes this with an inline policy, where `<ACCOUNT_ID>` is the 12-digit AWS account number:

```json
{
  "Version": "2012-10-17",
  "Statement": [{
    "Effect": "Allow",
    "Action": [
      "bedrock:InvokeModel",
      "bedrock:InvokeModelWithResponseStream"
    ],
    "Resource": [
      "arn:aws:bedrock:*::foundation-model/us.anthropic.*",
      "arn:aws:bedrock:*::foundation-model/anthropic.*",
      "arn:aws:bedrock:*:<ACCOUNT_ID>:inference-profile/*",
      "arn:aws:bedrock:*::foundation-model/*"
    ]
  }]
}
```

The file lists a root fix as still needed: updating `infrastructure/lib/claude-code-stack.ts` so the generated policy resource uses `us.anthropic.*` or a wildcard that covers both prefixes.